A slide-deck builder lets users pick a Claude model and a processing location. Its developer is adding an agent mode beside the single-call mode and wonders whether the dropdown needs two lists of compatible models.

One list is enough on the first-party Claude API. Data residency, which sets where inference runs through `inference_geo`, is available for the Messages API and for Claude Managed Agents on an identical set of models:

- Claude Fable 5.2, 5.1 and 5
- Claude Mythos 5.2, 5.1 and 5, plus Claude Mythos Preview
- Claude Opus 5.6, 5.5, 5, 4.8, 4.7 and 4.6
- Claude Sonnet 5.6, 5.5, 5 and 4.6
- Claude Haiku 5.5

The modes differ in where the value goes: on the request or as a workspace default for the Messages API, and in the model configuration for an agent. Older models return a 400 error when sent `inference_geo`.